**We signed a separate agreement with Anthropic rather than the standard Commercial Terms, so the Section D.4 exception to CMEK doesn't touch us, correct?**

That doesn't follow. The exception covers violations of Section D.4 of Anthropic's Commercial Terms of Service and also violations of equivalent terms in a customer's other applicable agreement with Anthropic. Violating the equivalent terms in your agreement allows Anthropic to preserve specific records under Anthropic-managed encryption, even though you use customer-managed encryption keys (CMEK).

It's one of three narrow cases, alongside a legal requirement to retain records and exigent risk of serious harm. Outside of CSAM screening, a human reviewer must explicitly decide on the preservation, and Anthropic's retention policy for commercial data applies. Every instance generates a Compliance API Activity Feed event with a reason code.